`github.com/anthropics/anthropic-cli/v2` is the Go module path of the `ant` CLI starting with version 2.0.0, the release that moves the CLI to Claude API version `2026-10-21`. The `/v2` suffix exists because Go requires the path of a module at major version 2 or later to end in that version. Installs through `go install` need the suffix. The earlier path still installs the latest v1 release and gives no error or warning.

```bash
# Before
go install 'github.com/anthropics/anthropic-cli/cmd/ant@latest'

# After
go install 'github.com/anthropics/anthropic-cli/v2/cmd/ant@latest'
```